The shared system prompt pattern in Claude API prompt caching is meant for a large system prompt that many requests reuse. The `system` value is an array of text blocks, and the breakpoint goes on the last one:

```json
"system": [
  {"type": "text", "text": "<large shared prompt>", "cache_control": {"type": "ephemeral"}}
]
```

Reuse depends on the bytes up to that breakpoint staying identical from one request to the next, including any tools, which render before the system prompt.